Reordering a host list won't let a duplicate into a Claude Tag Bundle: if another credential that isn't read-only has the same hosts and the same path prefixes, the order is ignored and the request fails. Read-only credentials, which people manage in claude.ai, are stricter, because sharing any host with one is enough, no matter which paths each uses. Whether you're adding or updating through the beta Claude Tag API for Claude Enterprise organizations, either conflict produces `409`.